**Keeping agents usable once the server runs no workflows**

Agents keep working through a shutoff of dynamic workflows (beta) on a self-hosted Claude Managed Agents server only if they no longer have workflows, since sessions can't start with agents that do. Prepare in two steps. List your agents, find those of multiagent type `multiagent_20261001`, and have their owners turn workflows off in each agent's workflow settings. Then ask the creator of any client or scheduled deployment on an earlier version of those agents to move to the new version.